A contracts manager has a supplier agreement written by the other party and wants every edit to appear as a visible insertion or deletion that the author can review. The docx skill in the resume-generator demo of the anthropics/claude-agent-sdk-demos repository covers this with its tracked changes workflow, also called redlining. The skill recommends it as the default for someone else's document and requires it for legal, academic, business or government documents.

The workflow has six steps:

1. Get a markdown representation of the document.
2. Identify all the changes needed and group them into batches.
3. Read the documentation and unpack the file.
4. Implement the changes in batches.
5. Pack the document back into a .docx file.
6. Do a final verification.

Planning happens in markdown, before anything is implemented in the document's XML, and the skill stresses that all changes must be implemented systematically.